`--groups` is an option of `sweep.mjs`, the extraction script in the Contract Reasoning skill of Anthropic's experimental Claude for Healthcare plugin. Without it, the script runs one toolless `claude -p` extraction per document. With it, the unit becomes the amendment family, a group of documents linked by an amendment chain. Supersession, where a later term displaces an earlier one, is then resolved where the chain is visible.